**Running a backfill and a live tail side by side**

*I want one job that follows new Claude Compliance API activities and another that loads history. Can they share a cursor?*

Give each its own, because the Activity Feed pairs a response field with a request parameter according to direction.

| Job | Save | Send as |
| --- | --- | --- |
| Incremental reads (newer activities) | `first_id` | `before_id` |
| Backfill (opposite direction) | `last_id` | `after_id` |

For the incremental job, keep paging until `has_more` is `false`, then save the `first_id` from that final response. On the next run, pass it unchanged as `before_id` to get activities newer than the saved cursor. Cursor values are opaque strings, so never parse them.